**Reference card: `inference_geo` with Claude Opus models**

**What it does.** `inference_geo` is the data residency setting that decides where model inference runs. The value `"global"` is the default and lets inference run in any available geography. The value `"us"` keeps inference on US-based infrastructure.

**Opus versions covered.** Six are supported: Claude Opus 5.6, Opus 5.5, Opus 5, Opus 4.8, Opus 4.7 and Opus 4.6.

**Where those versions are covered.**

| Platform | Messages API | Claude Managed Agents |
| --- | --- | --- |
| Claude API | Available | Available |
| Claude Platform on AWS | Available | Available |
| Claude Models on Google Cloud (Anthropic managed) | Available | Not listed |

**Where the value goes.** The answer changes with the product.

* A Messages API caller sends `inference_geo` with an individual request, or relies on a default set for the workspace. On Claude Models on Google Cloud (Anthropic managed), the workspace's inference geo settings cannot be configured.
* A Managed Agents developer pins `inference_geo` in the agent's model configuration. A session can replace the pinned value with an override given at session creation.

**Zero data retention (ZDR).** Data residency is eligible. The eligibility carries an exception: restrictions apply to models classed as Covered Models, so check that classification for the Opus version in use.

**HIPAA readiness.** Data residency is eligible here as well.

**Endpoint for both statuses.** The applicable endpoint is `/v1/messages` called with `inference_geo`. No other endpoint is named for the ZDR or HIPAA status of data residency.